A script that adds, removes or updates Claude Code plugin marketplaces can learn why a run failed from a `failureCode` such as `invalid_source`, and which marketplace was affected from `marketplace`; both fields exist only when relevant. The fields `command`, `outcome` and `message` accompany them, with `command` set to `marketplace-add`, `marketplace-remove` or `marketplace-update`. One argument needs special handling: adding or removing the reserved name `anthropic-plugin-directory` may yield no result line, so the script should test the exit code there. The object is the last stdout line when `--json` is passed to `claude plugin marketplace add`, `remove` or `update`.